Rana runs a small analytics team and keeps three coding conversations with Claude open at once. She loses track of which machine each one uses and which files each has touched, so she keeps a sticky note per conversation.

Claude Code in the Claude Desktop app, found under the **Code** tab, already shows this information. Each conversation there is a session, and the session details panel is a set of cards placed beside the chat. The cards report where the session runs, what it changed, and what it's running.

Two conditions decide whether Rana sees the panel. It appears only after she has started a session, and only while the chat is wide enough to hold it. If the cards vanish after she narrows the chat, the width condition is one thing to check.